Someone who wants to track spending, budgets, investments, and net worth in a single personal finance app, and to connect that app to Claude, can find such an option in the Claude marketplace. The entry carries the tagline "Your money, organized." and provides a connector that can be added to Claude. The app is Copilot Money, and the address of its page is claude.com/marketplace/plugins/copilot-money.